**Operator, customer and the limit on what gets charged**

An operator, in Linked billing, is the organization whose app sends Claude API requests and bills them to a linked customer's Claude organization. The feature is part of Claude Platform OAuth and is in beta. What the operator charges a customer for is limited to Claude usage caused in the operator's product by that customer and that customer's users. The product should state this limit to real customers before they link.